**I reused my code-review agent config in Claude Managed Agents for a competitor-pricing report. It has the web tools switched off. What must change so it can read current prices?**

A job that reads live web data needs its agent to have `web_search` and `web_fetch` set to `enabled: true`. In the Python SDK, flip both in the `configs` list of the built-in toolset:

```python
agent = client.beta.agents.create(
    name="Pricing Researcher",
    model="claude-opus-5-6",
    tools=[
        {
            "type": "agent_toolset_20260401",
            "default_config": {"enabled": True, "permission_policy": {"type": "auto"}},
            "configs": [
                {"name": "web_fetch", "enabled": True},
                {"name": "web_search", "enabled": True},
            ],
        },
    ],
)
```

Check the environment's networking as well. Under `limited` networking, these tools reach only hosts in `allowed_hosts`, so list the pricing sites there. Enable the web tools only for jobs that need the web.